The routing proxy at a concert-venue group decides where traffic goes by reading headers. Its developer wants calls to the prompt-vetting server tagged with `X-Forwarded-For`, `webhook-source` and `venue_id`.

All three names break the rules for **Custom request headers** in Inference hooks, the static headers a Claude Enterprise organization sends with each verdict request to its AI security server. Names must use standard HTTP token characters with `-` in place of `_`, so `venue_id` becomes `venue-id`. The other two collide with reserved names, which cover:

- client-address headers such as `X-Forwarded-*`
- the `webhook-*` signature headers
- the `X-Anthropic-*` prefix
- proxy and cookie headers
- request-framing headers such as `Content-*` and `Host`

Values have a limit too: printable ASCII only. A venue name containing an accented letter needs a plain code in its place.